Catching up on overdue maintenance, a moving company's developer finds that the software linking Claude to the crew-dispatch server is a major version behind, and wonders whether changing the version number is enough. For the Anthropic Helm chart that installs MCP tunnels on Claude Platform (research preview), going from 1.x to 2.0.0 involves two further changes, made in two places.

The first is in `values.yaml`, before upgrading. Chart 2.0.0 moves the tunnel ID from `api.wif.tunnelId` to `tunnel.id`, so the `tnl_...` value is relocated and `api.wif.tunnelId` is removed:

```yaml
tunnel:
  id: tnl_...
```

The second is in the Claude Console. The federation rule, which the chart's setup component uses for Workload Identity Federation, has its scope changed from `org:manage_tunnels` to `workspace:manage_tunnels`. The upgrade command itself should include `--version`.